A support team that receives a new customer issue has to decide what kind of problem it is, how urgent it is and where it should go. Anthropic's customer-support plugin, found in the GitHub repository anthropics/knowledge-work-plugins, covers these three decisions with a skill that returns a structured triage assessment together with a suggested first reply. That skill is named ticket-triage, and it works on support tickets and on customer issues described in plain text.